**Questions and answers: sourced and influenced deals in Common Room's roi-attribution skill**

*Where do "sourced" and "influenced" get their meaning?* From a definition template that the roi-attribution skill of the Common Room plugin has Claude propose. The meanings below are that proposal, and the user confirms or edits them.

*Which rep actions exist?* The skill lists five values for `filters.repMetrics` in `commonroom_query_analytics`, the tool for rep actions: `recordsAddedToSep`, `tasksMarkedDone`, `contactsResearched`, `recordsActioned` and `tasksDisqualified`.

*How does the template divide them?* Sourced actions are `recordsAddedToSep` to sequence destinations and/or `tasksMarkedDone`. Influenced actions are `contactsResearched` and `recordsActioned`. The template names `tasksDisqualified` in neither list.

*What timing is proposed?* To be sourced, an opportunity must have been created after the first sourced action, within 90 days. To be influenced, it needs any action before close. The sourced test depends on a created-date field on the Opportunity and can't be checked without one.

*How is an action connected to an account?* The Account's domain is compared with the company domain of the action. The fallback is the domain of the contact's email address.

*What kind of result follows?* Plain outcome figures, such as counts and amounts of opportunities won or created by month, type or stage, are exact. Attribution is narrower. The skill's Path A takes the actions of one rep, one segment or one month and reports which accounts opened opportunities, which is an account-level finding.